**Q: A teammate mentioned "mods" in Claude Code. Is that just a new word for plugins, or did something actually change?**

Something did change. Claude Code, Anthropic's agentic coding tool, added Claude Mods in version 2.1.287. The changelog entry reads: "Added Claude Mods: plugins may now modify deeper behavior". Plugins already existed, and what the release adds is their ability to modify deeper behavior of Claude Code.

The same release shipped a built-in mod called "You should know", in which a side agent flags things that you or Claude might miss. The following release, 2.1.288, added `$.ui.selection()` for mods, which returns the text you last selected in fullscreen mode.